Setting a prompt cache breakpoint on just one member tool of a computer use or browser use toolset isn't possible in the Claude API. All members of either toolset load as a single definition, and for that reason `cache_control` is not accepted within a member's `configs` entry. The supported location for the marker is one level up, on the toolset entry itself, where the breakpoint follows the full definition.